**We already deliver server-managed settings for Claude Code. Is setting Claude Desktop's SSH restrictions there enough?**

It isn't. If your organization delivers server-managed settings, set the SSH keys (`sshConfigs`, `sshHostAllowlist` and `disableDesktopLocalSessions`) there and also on each user's computer, in Claude Code's MDM policy if the computer has one or in the managed settings file if it doesn't.

The risk is clearest with `sshHostAllowlist`, the list of hosts that Claude Desktop may open SSH sessions to. When the list exists only in server-managed settings, Desktop can allow any host while it doesn't have your organization's settings. Putting the same list on each computer covers that gap. These steps apply to users signed in to Desktop with a Claude account.